With the column mapping approved, a consultant onboarding a client plan wants to know what file comes next, what it contains and where the data will end up.

In the LOAD-CLAIMS guide of the fraud-detection skill in anthropics/healthcare, the next file is the converter, `ingest/<payer>/ingest.sql`, or `.js` for X12 and FHIR sources. A SQL source follows this pattern:

```sql
INSERT INTO claims SELECT their_col AS claim_id, … FROM src.schema.table
```

CSV and Parquet sources follow this one:

```sql
CREATE TABLE claims AS SELECT … FROM read_csv('<glob>', …)
```

The target database is `~/.claude/data/healthcare/fraud-detection/data-cache/corpus.duckdb`. Order matters: `claims-schema.sql`, the file that defines the skill's canonical tables, must be applied to that database first, so that the tables exist with the right types before the converter runs.